A reading specialist requests two first-grade lessons, one for a spelling standard and one for a listening standard. She wants to be sure the spelling lesson has children write and the listening lesson doesn't turn into a writing exercise.

Anthropic's `k12-lesson-plan-creation` skill addresses this in its output contract: student tasks match the skill the standard names, in both directions. Decoding, spelling and writing skills happen on paper, with students reading and writing real words on a student page. Listening and speaking skills get spoken, pointed, sorted, drawn or circled responses.

Her spelling lesson therefore includes a page with real words, and her listening lesson might have children point, sort or circle. The contract adds that the lesson's scope statement binds every task that follows it, so later tasks must stay within the scope the lesson declared.